**Troubleshooting: a Claude API 429 arrives with no wait time**

**What you see.** Calls fail with HTTP 429, and the response has no `retry-after` header, so the retry loop crashes or spins.

**Why it happens.** `retry-after` states how many seconds to hold off, and retries sent before then might fail. The header is not guaranteed on a 429. In particular, it is always absent when the organization has reached its spend cap, the most it can spend on the API in a calendar month. Other 429s can lack it too, so its absence alone does not prove the cap was hit.

**Check the rate limits.** Open the Claude Console's Usage page at platform.claude.com/spending/api-usage. The **Rate Limit - Input Tokens** and **Rate Limit - Output Tokens** charts set the hourly maximum tokens per minute (uncached tokens, for input) against the current per-minute limit, for example per model. Peaks close to the limit show little headroom and suggest what limit to request.

**Fix the client.** Give a 429 without `retry-after` its own code path. When the header does appear, wait at least that long.

**Fix the capacity.** Both a larger monthly spend cap and higher rate limits are requested with **Request tier increase** on the Rate limits page, platform.claude.com/spending/rate-limits. If the need is urgent, contact Anthropic support at support.claude.com, which can raise limits as well. On Claude Platform on AWS, the button reads **Request higher limits** and requires the Claude Console Admin role plus two IAM actions, `ListAccountRateLimitIncreaseRequests` and `CreateAccountRateLimitIncreaseRequest`.